# Audit worksheet: hosts behind one boolean

To audit a Claude Managed Agents (beta) cloud environment with `limited` networking, count more than the `allowed_hosts` entries. When `allow_package_managers` is `true` (Java and PHP: `allowPackageManagers`; C# and Go: `AllowPackageManagers`), all hosts below are reachable as well. Anthropic maintains the list and may revise it, so recheck it at each audit.

Mark each group the agent really uses:

- [ ] **Python:** `pypi.org`, `files.pythonhosted.org`
- [ ] **Ruby:** `rubygems.org`, `index.rubygems.org`
- [ ] **PHP:** `packagist.org`, `repo.packagist.org`
- [ ] **Node.js:** `registry.npmjs.org`, `registry.yarnpkg.com`, `nodejs.org`
- [ ] **Rust:** `crates.io`, `index.crates.io`, `static.crates.io`, `static.rust-lang.org`
- [ ] **Go:** `proxy.golang.org`, `sum.golang.org` (only some `GET` and `HEAD` requests)
- [ ] **Java:** `repo1.maven.org`, `repo.maven.apache.org`, `services.gradle.org`, `plugins.gradle.org`, `plugins-artifacts.gradle.org`
- [ ] **Ubuntu apt:** `archive.ubuntu.com`, `security.ubuntu.com`, `ppa.launchpad.net`
- [ ] **Containers:** `registry-1.docker.io`, `auth.docker.io`, `production.cloudflare.docker.com`, `download.docker.com`, `ghcr.io`
- [ ] **Code hosting:** `github.com`, `api.github.com`, `codeload.github.com`, `raw.githubusercontent.com`, `objects.githubusercontent.com`, `release-assets.githubusercontent.com`, `gitlab.com`, `bitbucket.org`

Next, record whether the agent reads untrusted input: repository files, fetched web content or third-party tool output. Any of these can hold a prompt injection, and a successful one could copy files out through an allowed host, because hosts other than Go's module services accept uploads.

Two findings lead to two actions. If the environment specifies no `packages`, leave the flag `false` and put only the hosts you marked into `allowed_hosts`. If the agent has the `bash` tool, set that tool's permission policy to `always_ask` or `auto`.